HTTP vals, cron/intervals, SQLite and email are four of the topics handled by one set of platform skills in the Claude marketplace. OAuth, React UI, third-party integrations and templates make up the other four. All eight are named in the listing of a plugin meant for people who build and deploy on Val Town, and that plugin also carries the platform's MCP server. It is listed as Val Town.